`/radio` became available in more environments with Claude Code 2.1.251: Bedrock, Vertex AI, Foundry, Claude Platform on AWS, and sessions where telemetry is disabled. The footer PR badge changed in that release too. On Bedrock, Vertex, and Foundry, and when telemetry is off, it calls the GitHub API directly via `gh auth token`, `GH_TOKEN`, or `GITHUB_TOKEN`, instead of using `gh pr view`.